# One setting, five outcomes: `thinking: {type: "disabled"}` across Claude models

In a Claude API request, the `thinking` parameter governs whether the model reasons before it answers, and `output_config.effort` sets the effort level. An explicit `{type: "disabled"}` looks portable, but its result depends on the model that receives it.

| Model | Result of `thinking: {type: "disabled"}` | What to send |
| --- | --- | --- |
| Opus 4.8, Opus 4.7 | Accepted | No change |
| Claude Opus 5, Claude Haiku 5.5 | Accepted at effort `high` or below; 400 at `xhigh` or `max` | Keep effort at `high` or below |
| Fable 5/5.1/5.2, Mythos 5/5.1/5.2 | 400 at any effort | Omit `thinking` entirely |
| Claude Opus 5.5, Claude Opus 5.6, Claude Sonnet 5.6 | 400 at every effort level | Omit `thinking` and lower `output_config.effort` |
| Claude Sonnet 5.5 | 400 | `{type: "between_tools"}`, or thinking on at a lower effort |

Several details sit behind the table. Claude Opus 5 thinks by default, so leaving the parameter out runs adaptive thinking and does not disable it. Claude Haiku 5.5 also returns a 400 when effort changes per message while thinking is off.

Claude Opus 5.5 answers with `"thinking.type.disabled" is not supported for this model. ...`, and it refuses `{type: "enabled", budget_tokens: N}` in the same way, naming `"thinking.type.enabled"`. Claude Opus 5.6 and Claude Sonnet 5.6 share both errors, on Amazon Bedrock too, and they reject `between_tools` as well.

Under `between_tools`, Claude Sonnet 5.5 does not think before responding. The brief updates it writes between tool calls still arrive as thinking blocks, so response-handling code should expect that block type.